Deadline distance and the nature of the harm sort most new matters at a law school clinic. Days to a deadline, a safety issue or imminent irreversible harm make a matter Urgent. Weeks to a deadline, with ongoing harm that is not immediately irreversible, make it Time-sensitive. A matter with no immediate deadline is Standard and queues normally. An issue beyond the clinic's practice areas is labeled May be out of scope and flagged for referral assessment. These four classifications, described as "Not a case-acceptance decision — a triage input," come from the client-intake skill in Anthropic's claude-for-legal legal-clinic plugin.